To satisfy a rate-limiting proxy that recognizes callers by `X-Api-Key`, the developer of a travel-itinerary planner added that header to the TypeScript client by hand. The proxy's trace now shows the Claude key twice, once there and once in `Authorization`.

`@anthropic-ai/sdk` v1, the first major version on Claude API version `2026-10-21`, sends `apiKey` as `Authorization: Bearer <key>`. Setting `X-Api-Key` yourself is right, but it needs a second entry, `Authorization: null`, which keeps the key from going out there as well:

```typescript
const client = new Anthropic({
  apiKey,
  defaultHeaders: { "X-Api-Key": apiKey, Authorization: null }
});
```

One exception matters if the app uses the SDK's environment work poller or worker. Those are given their own key, so they omit the `X-Api-Key` and `Authorization` default headers from their own requests. Where the proxy can be edited, having it read `Authorization` removes the need for this override.